**If the worker dies hard, won't the next session just pick up the leftover memory folder and upload what's in it?**

It won't. In a self-hosted Claude Managed Agents environment, an `EnvironmentWorker` (Python, TypeScript or Go SDK) that is killed before teardown leaves its store directory under `/mnt/memory/`, and any edits in it that hadn't synced are lost. The next worker refuses a work item when something already exists at the store's path.

Remove the leftover directory, for example `/mnt/memory/user-preferences/` for a store named "User Preferences", before the next session that attaches that store. To avoid a repeat, wire SIGTERM and SIGINT to cancellation, stop workers with SIGTERM, and allow at least 30 s before a hard kill.